What gets restarted after a pooler's mode changes? A developer at a catering company is writing that runbook entry for a menu-costing agent on self-hosted Claude Managed Agents, whose PgBouncer connection pooler is moving from transaction mode to session mode ahead of 0.20.0.

The answer depends on who controls PgBouncer. If you run it yourself, stop it with its `SHUTDOWN` command and start it again. If you reload it instead, or a provider manages it, restart the servers right after the change.

On Kubernetes:

```bash
kubectl -n cma-server rollout restart deployment -l anthropic.com/role=server
```

On Docker Compose, in the running stack's directory:

```bash
docker compose restart cma-server
```

On 0.15.0 or earlier, the Compose service is named `cma-onprem`, so that name replaces `cma-server` in the Compose command. Skipping the reconnection can leave sessions unresponsive for several minutes.